A deploy script for a weather-alert agent fails at the step that saves its configuration. The developer had pasted a forecast server's numeric address as the first item among the sites that the agent may read, and now needs to know which item caused the failure.

Claude Managed Agents validates the `allowed_domains` and `blocked_domains` lists of `web_search` and `web_fetch`. A list that breaks the domain list rules is rejected with a 400 `invalid_request_error` on agent create or update, and on session create or update when that request supplies `tools`. The message names the list and the zero-based index of the entry:

```
allowed_domains.0: IP addresses are not supported...
```

Index `0` points to the first entry. IP addresses are rejected in any form, so the developer replaces it with a plain hostname such as `example.com`, with no `https://`, port or wildcard, and runs the script again.